When a safety classifier declines a request to Claude Opus 5.6, a developer doesn't necessarily have to write the retry. The request can be tried again on the server using one of three models: Claude Opus 5.5, Claude Opus 5, or Claude Opus 4.8. The feature that does this is server-side fallback, a beta offered only on platforms that support it.